**Odd one: a share I remember from months ago is now at the top of the list with yesterday's date. Was it re-created?**

Not necessarily. An edit has the same effect. The Claude Enterprise Plugins API orders the result of `GET /v1/organizations/plugins/{plugin_id}/shares` by `granted_at`, with the newest first. That timestamp starts out as the moment the plugin's owner gave the share. If the owner changes the share in claude.ai afterward, `granted_at` becomes the time of that change, and the record moves up the list accordingly.

So the top entry is the share most recently given or modified, which may be an old one. If you need original share dates, store `granted_at` the first time you see each share, keeping in mind that it may already reflect an edit.